Nadia has just taken over infrastructure for a small tutoring company, and she wants her Terraform configuration to tell her which memory stores exist before she changes anything. The Anthropic Terraform provider includes a data source for this, `anthropic_beta_bedrock_memory_stores`. It lists memory stores and returns them in `items`, a read-only Attributes List. All of its arguments are optional, so an empty block is enough for a first look.

```hcl
terraform {
  required_providers {
    anthropic = {
      source = "anthropics/anthropic"
    }
  }
}

data "anthropic_beta_bedrock_memory_stores" "stores" {}
```

Running `terraform init` installs the provider from the Terraform Registry. `anthropics/anthropic` is the only official source address, and a provider installed from any other address could read her Anthropic credentials. The provider is in public beta, so breaking changes may require her to update this configuration later.